"What number do we need to hit before we can call this done?" A board member puts the question to Marcus, the chief of staff leading AI adoption at a regional retailer. Marcus has been trying to build a five-point scale for each department so he can answer.

Claude Academy's tutorial "Building AI-fluent organizations" describes something different, the AI fluency ecosystem, made of mindsets (what people believe about AI), skills (their ability to complete complex tasks with it) and access (what they can use). The ecosystem isn't a rubric. It has no finish line and no "good rating," and its three parts are interconnected. Leaders use it as a framework for setting strategy. Marcus can drop the scale and show the board how his strategy addresses each of the three levers.